The most recent message in a conversation, not the first one, determines when a chat's retention clock starts in a Claude Enterprise organization that has set a retention period. A long-running chat is therefore measured from its final message. This follows from the rule behind the Enterprise plan's custom data retention controls, which base retention on the last observed activity. Where a custom project period is also set, it takes precedence over the chat period.